Infrastructure templates at a code-review vendor assume that one kind of boundary works everywhere Claude runs. The vendor now has to keep two groups of clients apart.

Those groups are end customers (the vendor's clients) who are eligible for zero data retention (ZDR) and those who aren't. For models covered by the Platform Zero Data Retention terms, the boundary depends on the platform:

- **Claude API, Claude Platform on AWS, Claude Models on Google Cloud (Anthropic managed):** separate workspaces.
- **Amazon Bedrock:** separate AWS accounts.
- **Claude Models on Google Cloud (Google managed):** separate Google Cloud projects.
- **Microsoft Foundry:** separate Azure subscriptions, with eligible end customers in one that has Legacy ZDR.

The last three add a handoff to the Anthropic account team. The vendor sends each group's AWS account IDs, project numbers (saying which group each one serves) or subscription IDs.